Claude in Chrome admin controls are the organization-level settings for Claude's browser extension, and they are available on Team and Enterprise plans. To reach them, sign in to Claude with an Owner or Primary Owner account and go to Organization settings > Claude in Chrome, which is located at claude.ai/admin-settings/browser-extension.